**Recipe card: from a file on disk to a path inside a Claude Managed Agents session (Go)**

*Ingredients:* a client from `anthropic.NewClient()` (module `github.com/anthropics/anthropic-sdk-go/v2`), an agent and an environment that already exist, and a local `data.csv`. All calls below belong to the beta Managed Agents surface under `client.Beta`.

*Stage one, upload.* The opened file goes straight into the `File` field, and the deferred `Close` releases the handle afterwards.

```go
csvFile, err := os.Open("data.csv")
if err != nil {
    panic(err)
}
defer csvFile.Close()

file, err := client.Beta.Files.Upload(ctx, anthropic.BetaFileUploadParams{File: csvFile})
if err != nil {
    panic(err)
}
```

*Stage two, mount.* From here on the file is known by `file.ID`, and the session refers to it by that ID.

```go
session, err := client.Beta.Sessions.New(ctx, anthropic.BetaSessionNewParams{
    Agent:         anthropic.BetaSessionNewParamsAgentUnion{OfString: anthropic.String(agent.ID)},
    EnvironmentID: environment.ID,
    AsyncTools: anthropic.BetaManagedAgentsSessionAsyncToolsParamsUnion{
        OfEnabled: &anthropic.BetaManagedAgentsSessionAsyncToolsEnabledParams{},
    },
    Resources: []anthropic.BetaSessionNewParamsResourceUnion{{
        OfFile: &anthropic.BetaManagedAgentsFileResourceParams{
            FileID:    file.ID,
            MountPath: anthropic.String("/data.csv"),
        },
    }},
})
if err != nil {
    panic(err)
}
```

*Notes on the details.* Inside `anthropic.BetaManagedAgentsFileResourceParams` the two strings are written differently: `FileID` accepts the ID as is, while `MountPath` needs the `anthropic.String` wrapper. The struct becomes a session resource by being placed in the `OfFile` variant of one `Resources` entry. The braces after `BetaManagedAgentsSessionAsyncToolsEnabledParams` are empty on purpose, since selecting `OfEnabled` with that empty struct is what switches async tools on. The agent ID should come from storage: agents persist, so they are created once during setup and reused for every new session rather than created per request.